**Q: I'm new to Claude and tend to just start typing and figure out what I want as I go. Is there something I should do before opening a chat so I don't burn through my message limit?**

Take a minute to plan first, since planning cuts down the back-and-forth messages a conversation needs. Ask yourself three questions. What specific information or help do I need from Claude? Can several related questions go into a single message? Is there background I can supply upfront? For example, if you want help with a presentation, state the goal, give the audience and topic, and list your related questions together in the opening message.